`Your account is on hold` is Claude Code's message for a suspended Claude account behind the login. It has two forms:

```text
Your account is on hold and can't use Claude Code. View details or appeal: https://claude.ai/restricted
Your account is on hold and can't sign in to Claude Code. View details or appeal: https://claude.ai/restricted
```

The first appears when Claude Code tries to renew a saved login and learns of the hold. The second appears when a sign-in completed in the browser reports it. The link shows the hold's details and lets you appeal.